At a game studio, staff keep one project per title, and several have complained that notes from one title show up in their unrelated chats. The administrator, Kofi, doesn't want to ask sixty people to flip a switch in every project.

The studio runs Claude Desktop on third-party (3P). In version 20.10192.0 or later, a project shares memory (Claude's saved notes) by default with the user's chats and tasks outside it. To keep project memory separate for everyone, Kofi adds two tool names to the `disabledBuiltinTools` setting:

```json
[
  "mcp__cowork__memory_list",
  "mcp__cowork__memory_read"
]
```

The change has a side effect that he should announce first: Claude then also can't read the user's memory in scheduled tasks outside a project. A producer whose scheduled morning summary relies on saved preferences would notice the difference.